**Q: Need faster, cheaper replies from Claude Haiku 5.5. Just kill thinking?**

You can, under one condition. Claude Haiku 5.5 has adaptive thinking (the model chooses when and how much to think) on by default, and this request field turns it off when effort is `high` or lower:

```json
{
  "thinking": {"type": "disabled"}
}
```

Disabling is not the preferred lever, though. The optional `effort` parameter exists to trade response quality against speed and cost, and on Claude Haiku 5.5 it is the better way to make that trade. Try adjusting `effort` first. If you do disable thinking, keep effort at `high` or below, because that is the range where the setting is available.